The Sync action at Organization settings → Organization and access → User provisioning → SCIM directory sync → Sync is where a Claude Enterprise admin re-syncs a group after renaming it in the identity provider (IdP). Re-syncing is required after such a rename. If the group name in the IdP no longer matches what is configured in Claude.ai, members of that group lose access to the organization until the group mappings are updated.